A web developer named Sunita asks Claude Code, running on Linux, to shut down her test server. Claude issues one `pkill` command and then a second, more specific one, and she saw no alert between them.

The explanation sits in the result of the first Bash tool call:

```text
pkill: refusing to run — this pattern matches the Claude CLI process (PID 12345). Narrow the pattern, or target your own children with `pkill -P $$ ...`.
```

On Linux only, Claude Code refuses a `pkill` or `pkill -f` command whose pattern matches its own process. The refusal goes into the Bash tool result and is not shown as a banner in the terminal. Claude receives it there and usually adjusts the command on its own, so Sunita often has nothing to do.